**Converting a spreadsheet row by row**

A data-pipeline startup reviews flagged messages in a spreadsheet, with one row per message and an overall ruling on top. Its developer wants Anthropic to receive both levels.

The Safety Cases API (beta, part of the Compliance API) supports both. The top-level `determination` judges the whole Safety Case, Anthropic's notice listing the messages. The optional `verdicts` list judges messages individually. Each entry has an `item_id`, its own `determination`, and a singular `policy_category`, which is one category or `null`, and always `null` for `no_violation`. In Python on Claude Platform, `null` is `None`:

```python
client = anthropic.Anthropic(api_key=os.environ["ANTHROPIC_ADMIN_KEY"])

case = client.beta.compliance.review.cases.respond(
    "rvc_01Hq3Zt8KpWv5NcR2yLbXs7D",
    determination="violation",
    policy_categories=["cyber"],
    verdicts=[
        {
            "item_id": "msg_01XFDUDYJgAACzvnptvVoYEL",
            "determination": "no_violation",
            "policy_category": None,
        }
    ],
)
```

Here one message is cleared while the case is confirmed. The response closes the case for good.